**Glossary for Security posture detection rules**

These terms appear in Anthropic's sample rules for alerting on changes to an organization's Security posture on Claude Platform.

**Activity Feed.** The part of the Compliance API that records the activities the rules read. The Compliance API must be enabled first.

**SIEM.** A security information and event management system. The sample rules run there and assume that it already holds the Security posture activities.

**Rule.** A plain description paired with a query. The query is written in no particular query language and uses the Activity Feed's field names. Apart from `stored_at`, a name that is not a feed field is a list or alias that you define.

**`stored_at`.** The time at which you stored an activity. It is the sample rules' own name for that time and is added alongside the feed's fields.

**`accepted_risk`.** A `status` showing that someone accepted the risk of not meeting a security control. The alert lets a second person review that decision:

```sql
type == "org_security_control_attestation_updated"
AND status == "accepted_risk"
AND actor.type != "system_actor"
```

**`control_failed`.** A `status` showing that someone attested to a control as Failed. The alert gets someone to follow up on the control:

```sql
type == "org_security_control_attestation_updated"
AND status == "control_failed"
AND actor.type != "system_actor"
```

**`lapsed`.** An `action` showing that an attestation ended automatically, because the control's check result or current value no longer matches the one the attestation was saved on. It is not triggered by the end date (`review_date`) passing, it can arrive late, and it calls for a review of the control that it names:

```sql
type == "org_security_control_attestation_updated"
AND action == "lapsed"
```